Creating a new account when you apply? Select **Company or organization**. Otherwise, a Claude Platform applicant signs in to Anthropic's Verification Portal with an existing Console account. The following step is picking which organization applies, and a click on **Start application** brings up the prompts to follow. This sequence opens the Enterprise Frontier Safeguards (beta) application, found at https://portal.anthropic.com/programs/efs-application.